**Where does Anthropic publish the MCP tunnel chart and images? I need full references for a script.**

All three Claude Enterprise MCP tunnel artifacts are under `us-docker.pkg.dev/anthropic-public-registry`. The Helm chart is in `charts/`, and the two container images are in `images/`:

```text
us-docker.pkg.dev/anthropic-public-registry/charts/tunnel@<chart-digest>
us-docker.pkg.dev/anthropic-public-registry/images/tunnel-gateway@<gateway-digest>
us-docker.pkg.dev/anthropic-public-registry/images/tunnel-client@<client-digest>
```

Swap each placeholder for the matching digest, which starts with `sha256:`. Copy the digests from the MCP tunnel releases page and not from the registry, since older signed releases also pass signature verification. These are the references that you verify with cosign before an install or upgrade.